**Q: My Claude Code mod's hook calls `next` and that takes ages. I thought hooks get killed after 10 seconds. Am I in trouble?**

The 10-second figure applies to Claude Code versions before v2.1.339. On v2.1.339 or later, a mod hook gets 40 seconds of its own execution time for one event. A `prompt.edit` hook is the exception and gets only 50 milliseconds.

In either case, the clock measures your hook's own work. Time spent inside `next` doesn't count, and neither does time inside a mods API call (the `$` methods), with one exception: `$.clock.sleep` does count. A slow `next` therefore won't use up this limit, but a long sleep or a heavy computation will. Claude Code skips a hook that exceeds a time limit.